**Code execution in the Claude Office add-ins**

Code execution in Claude for M365 is available with a Claude account sign-in. On third-party platforms it works on Foundry direct and on LLM gateways that the add-in detects as routing to Microsoft Foundry or the Anthropic API, where the provider allows it; the add-in checks when it connects and when the user changes models. On Foundry, code execution needs a deployment hosted on Anthropic and isn't available on deployments hosted on Azure. Amazon Bedrock and Google Cloud Vertex AI don't offer it.